**Incident review: falling cache reuse in a customer support agent**

*Context.* A support agent on the Claude API used prompt caching, which reuses an unchanged request prefix ordered `tools`, `system`, `messages`. It had a long system prompt and a large catalog of custom tools for orders, refunds and shipping.

*What happened.* An engineer added logic that enabled the web fetch tool only on turns where the customer pasted a link, and disabled it on the following turn. Conversations containing links began to reprocess the system prompt and the history repeatedly.

*Cause.* Each switch of web fetch between requests invalidates two cache levels, system and messages. A single pasted link therefore caused two invalidations, one when the tool appeared and one when it went away. Web search would have produced the same result.

*Related risk.* On models with preserved thinking, editing the tools also invalidates the thinking blocks after the edit, and a request that sends those blocks back can receive a 400 error. Changing tools by appending a message avoids that error.

*Fix.* The team kept the web fetch setting constant for the life of each conversation.

*Follow-up.* The same engineer had planned to add refund and shipping tools only when a conversation needed them. Modifying tool definitions invalidates the entire cache, so the team adopted the tool search tool, which loads tools on demand without breaking the cache. The rarely used tools were deferred with `defer_loading`, which keeps them out of the system-prompt prefix. When tool search finds one, its definition enters the conversation history as a `tool_reference` block and the prefix does not change.

*Takeaway for reviewers.* Toggling web search or web fetch costs the system and messages caches, while discovery through tool search keeps the prefix cache.